A litigation support specialist keeps exporting documents from the firm's review system and uploading them to a chat, and he asks whether Claude can look in the system itself. MCP Connectors do this. Each one gives Claude access to a specific data source over the Model Context Protocol (MCP), an open standard that lets Claude query the provider's system directly rather than working off an uploaded copy. Anthropic's guide to Claude for the legal industry says the distinction matters in legal work, "where confidentiality and privilege must be preserved end to end." For his area, e-discovery and review, the guide lists connectors for Everlaw, Relativity and Consilio among those most relevant to legal organizations.